Each new function in a language school's study assistant costs its developer the same chores: write a JSON schema, extend the dispatch code, format results, catch exceptions, keep the message list in order.

The tool runner, an SDK abstraction on Claude Platform, replaces that hand-written loop for agents with multiple tools, parallel calls and errors. Error wrapping, result formatting and conversation management happen internally. In Python it sits in the beta namespace as `client.beta.messages.tool_runner()`, and the `@beta_tool` decorator derives a tool's input schema from the function signature.

```python
import json
import anthropic
from anthropic import beta_tool

client = anthropic.Anthropic()

@beta_tool
def list_lessons(date: str) -> str:
    """List lessons on a given date.

    Args:
        date: Date in YYYY-MM-DD format.
    """
    return json.dumps({"lessons": ["Spanish A2"]})

final_message = client.beta.messages.tool_runner(
    model="claude-opus-5-6",
    max_tokens=1024,
    tools=[list_lessons],
    messages=[{"role": "user", "content": "What lessons are on March 30, 2026?"}],
).until_done()
```

More decorated functions go in the `tools` list. `until_done()` returns the final message once the loop completes.